A film-subtitling tool waits until a translation session no longer fits the model's context window, then asks Claude to shrink it. It also lets each studio select its own Claude model, with no check of what that model can do.

Both habits conflict with on-demand compaction, the Claude API beta that condenses a conversation into a signed `compaction` block. First, the chosen model has to support it. A call to the Models API with the `compact-2026-09-04` beta header answers that through the model's `capabilities.compaction` field (`Capabilities.Compaction` in C# and Go). Second, the conversation sent for summarizing must itself still fit in the context window, which makes compaction a step to take before the overflow.

The tool should read the capability when a studio picks a model, and trigger compaction at a token count below the window size.